The `incident-triage-runbook` skill, part of the "Ship Your First Managed Agent" workshop in Anthropic's anthropics/cwc-workshops repository, opens its order of operations with recent deploys. Step 1 reads: "Pull deploys for the last 6h. Don't open the log first." An agent following this incident runbook therefore starts with the list of what was deployed in the previous 6 hours and leaves the log for a later step. The runbook also asks anyone who changes the order of its steps to say why in #sre.